**User account problems that stop a Claude-issued identity assertion**

With Claude-issued auth, Claude itself issues the identity assertion that lets a member auto-connect to an MCP server through enterprise managed authorization. Details of the person's account can cause a refusal. An email address containing a non-ASCII character yields "email_unsupported", an account lacking any email address yields "email_missing", and organization membership that cannot be confirmed yields "not_org_member". In the Claude Compliance API feed at `GET /v1/compliance/activities`, these reason codes are found in the `error_subtype` field of a `mcp_server_managed_auth_token_exchanged` activity whose `error_type` is "identity_assertion_refused".